Marta runs IT for a small architecture studio and couldn't get the Claude desktop app onto a Debian 12 workstation through Anthropic's apt repository. She still wanted the official package and not a copy from somewhere else.

The Claude desktop app on Linux (beta) can be fetched as a `.deb` file directly from that repository. One command reads the repository index, picks the newest package for the machine's architecture, and saves it in the current directory:

```bash
curl -fLO "https://downloads.claude.ai/claude-desktop/apt/stable/$(curl -s "https://downloads.claude.ai/claude-desktop/apt/stable/dists/stable/main/binary-$(dpkg --print-architecture)/Packages" | grep '^Filename: pool/main/c/claude-desktop/claude-desktop_' | sort -V | tail -n 1 | cut -d' ' -f2)"
```

Marta doesn't need to look up a version number or an architecture name, since the command works out both. This route is the fallback. The apt repository remains the normal way to install on Ubuntu 22.04 or later and Debian 12 or later.